A Smart Report on Claude usage has a rendering that ties its findings to individual members, and the people a report is shared with may or may not be allowed to open it. After a sharing change, the Compliance API (`GET /v1/compliance/activities`) records the resulting permission on a `claude_insights_report_sharing_updated` activity, next to the report's `report_id`. The always-present boolean that holds it is `attributed_view_allowed`.

```json
{
  "type": "claude_insights_report_sharing_updated",
  "report_id": "insr_01HX...",
  "attributed_view_allowed": false
}
```